**Reference: the nine tool categories of Grafana (self-hosted)**

Grafana (self-hosted) is a Claude marketplace plugin that gives Claude Code tools for working with a live Grafana instance. The tools fall into nine major categories, each with its own scope.

| Category | What its tools cover |
|---|---|
| Dashboards | Search, summarize, patch |
| Datasources | List, retrieve |
| Prometheus | Query execution, metric exploration |
| Loki | Log and metric analysis |
| Alerting | Rule and contact point management |
| Incidents | Creation and activity tracking |
| OnCall | Schedule and shift visibility |
| Navigation | Deep linking |
| Annotations | CRUD (create, read, update, delete) and tag management |

Several contrasts are visible when the rows are compared. Prometheus and Loki both touch metrics, but the Prometheus tools run queries and explore metrics, while the Loki tools analyze logs as well as metrics. Dashboards can be patched, whereas the Datasources category is described in terms of listing and retrieving. Incidents can be created and their activity followed, and OnCall shows schedules and shifts. Contact points belong under Alerting, next to alert rules, and tags belong under Annotations.

A Claude Code user reaches these categories through natural language, directly from the editor. According to the marketplace listing, dashboards, datasources, alerting rules, incidents and on-call schedules can all be managed from there. The user can ask to query Prometheus metrics or Loki logs, to create and patch dashboards, to manage contact points, or to get a deep link, meaning a link that leads to a specific panel.